**Async tools under a session budget**

Async tools change how a Claude Managed Agents (beta) session budget is enforced: the platform also checks the cap before each tool call, and new calls don't run once it is reached. Open work, including a call that you allow at the cap, can add to list cost until it ends. An idle event with `requires_action` can come before `budget_reached`. After your confirmation or tool result, the session can go `running` with no model request and then go idle with `budget_reached`.